Lena's clinic-scheduling bot stopped its tool loop with `break` when Claude asked to cancel a booking. Later a fresh loop picked the unfinished turn up, and the cancellation went through although it appeared nowhere in the message she inspected.

This is how message threads (beta) behave in the Anthropic Ruby SDK. A tool runner, created with `thread.tool_runner`, that resumes a turn also runs the turn's earlier tool calls. Those calls are not in the message the runner yields, and they include calls that an earlier runner stopped at with `break`.

To decide which calls run, Lena finishes the turn without a runner:

```ruby
thread.send_message
```

Called with no messages, `send_message` resumes the stopped reply. She then finds the turn's tool calls in `thread.messages` and answers them herself. Resuming applies with `resumption` enabled and the `resumption-2026-10-08` beta.